# Code Review: Moving a Ruby Service to Microsoft Entra ID on Foundry

A pull request changes how a Ruby service signs in to Claude in Microsoft Foundry. The service uses `Anthropic::FoundryClient`, the Anthropic Ruby SDK's client for Foundry.

Before:

```ruby
anthropic = Anthropic::FoundryClient.new(
  resource: "example-resource",
  api_key: "my-foundry-api-key"
)
```

After:

```ruby
anthropic = Anthropic::FoundryClient.new(
  resource: "example-resource",
  azure_ad_token_provider: -> { fetch_entra_id_token(scope: Anthropic::FoundryClient::ENTRA_ID_SCOPE) }
)
```

**The argument is correct.** `azure_ad_token_provider` takes the place of an API key. It expects a callable that returns an access token, and the token must be for the `Anthropic::FoundryClient::ENTRA_ID_SCOPE` scope, which the lambda passes along.

**Change requested: cache the token.** `fetch_entra_id_token` is the service's own helper, and as written it obtains a new token whenever it runs. The client invokes the provider on every attempt, retries included. The helper should keep the token and return it again until it is close to expiry.

**Optional: drop the literal resource name.** When `resource` is omitted, the client reads `ENV["ANTHROPIC_FOUNDRY_RESOURCE"]`. The old key did not need to be in the code either, since `api_key` defaults to `ENV["ANTHROPIC_FOUNDRY_API_KEY"]`.

**Check the `model` values.** The service's `messages.create` calls pass `model: "claude-sonnet-5-6"`. On a Foundry client that string is the name of a Foundry deployment, so it has to match what the deployment is called.

**About the proposed follow-up.** The description suggests moving the nightly jobs to Message Batches on this client. That plan will not work. `Anthropic::FoundryClient` shares the interface of `Anthropic::Client` except for the Message Batches and Models APIs, neither of which Foundry serves.